**What can I search on with the Wyndham plugin in Claude?**

Destination, budget, travel dates and local attractions are the criteria named for the Wyndham Hotels and Resorts plugin for Claude, and its marketplace listing adds "and more" after them. The listing says you can find hotels the way you naturally talk and get personalized recommendations tailored to your needs. One of its suggested prompts combines a destination with a budget in a single sentence: "Recommend a beach vacation in Mexico under $250 per night." Another pairs a local attraction with a nightly price limit by asking for a hotel near Great Smoky Mountains National Park under $175 per night.